Go developers who use Claude on Microsoft Foundry got a client for it in the Anthropic Go SDK on 2026-09-18, with release 1.74.0. That release also covered a case in environments where one process has already started a lease and a different process picks it up: continuing such a lease became possible through `HandleItem`.